The Modern Web Guidance skill acts before any code is written. When a user asks a coding agent equipped with it to implement a feature, the skill searches for the latest best-practice guide and retrieves it first. The example request in the plugin's Claude marketplace listing is "Add a popover menu using modern web APIs".